**Q: Does `enrolled_state` actually affect anything in the healthcare fraud-detection skill, or is it just a descriptive field I can be loose about?**

It affects detection. In the `enrollment` table of the fraud-detection skill in Anthropic's anthropics/healthcare repository, `enrolled_state` is the member's state of enrollment, taken from the 834 enrollment feed or the payer's member master. The value routes two things. First, it routes the state-excluded-provider checks, which belong to detector D3. Second, it routes the state policy lookup used by detectors D4, D19 and D20. So four of the skill's deterministic detectors depend on this column: D3 for state exclusions, and D4, D19 and D20 for state policy.